`anthropic.NewUserMessage` and `anthropic.NewTextBlock` build the prompt inside a basic Claude API Go SDK request. The inner helper, `anthropic.NewTextBlock`, wraps the text, and the outer one turns the block into a user message. The message goes into the `Messages` slice of `anthropic.MessageNewParams`, next to `Model` and `MaxTokens`. This example addresses Claude Opus 5.6:

```go
anthropic.MessageNewParams{
    Model:     "claude-opus-5-6",
    MaxTokens: 16000,
    Messages: []anthropic.MessageParam{
        anthropic.NewUserMessage(anthropic.NewTextBlock("What is the capital of France?")),
    },
}
```